The domain allowlist is a Zoom Marketplace setting that the Zoom plugin's `zoom-apps-sdk` skill describes as non-negotiable for Zoom Apps. It must include the app's own domain, `appssdk.zoom.us`, and any CDN domains. If the domain is not on the list, the app shows a blank panel with no error. Developers who use ngrok for local development have an extra chore, because ngrok URLs change on restart and Marketplace must be updated each time.